Keep client retry logic for overload and rate limit errors even after listing backup models on a Claude API request. Those errors never cause a switch to a backup model, so the application must retry them itself. The `fallbacks` field, part of the server-side fallback beta, responds to one thing only, which is a refusal issued by a safety classifier.